**Aren't 401 and 403 basically the same problem? My error handler for Claude in Microsoft Foundry prints "bad credentials" for both.**

Split them, because they lead to different checks. A `401 Unauthorized` or `Invalid API key` error is about the credential: verify that the API key is correct or, if you authenticate with Microsoft Entra ID, that the access token is valid and unexpired. A `403 Forbidden` suggests that the Azure account might lack the necessary permissions. The thing to inspect then is Azure role-based access control (RBAC): the account needs an appropriate role assigned, for example **Foundry User** or **Cognitive Services User**. A more useful handler would say "check the key or token" for 401 and "check the Azure RBAC role" for 403.